At a small online bookshop, Tomás is the only backend developer. He already watches his services in an observability platform, the tool where he inspects traces of what his software does. He recently added Claude to draft product descriptions, and he would rather not open a separate dashboard just to see those calls.

OpenTelemetry for the Claude Platform addresses this. Anthropic has made it generally available so that developers can trace Claude requests in the observability platform they already use. The condition is compatibility: Anthropic says the tracing works with any OpenTelemetry-compatible tool. Tomás's first step is to confirm that his platform supports OpenTelemetry. If it does, he can trace his Claude requests there, in the same place where he already looks at the rest of the shop's software.